**I watch my Claude usage pretty closely. If my Home Screen widget asks Claude something on its own, I assume that comes out of my normal limits?**

That's correct. When a Home Screen widget made in the Claude mobile app asks Claude, the request counts toward your usage limits. After those limits, it uses credits if you have credits turned on. This matters because, once you allow access, the widget can ask Claude even when the Claude app is closed, so it can draw on your usage without a chat being open. The widgets were announced on December 14, 2026, as a beta for Pro, Max, and Ultra plans.